# Purview label results in the Compliance API activity feed

The Compliance API lists an organization's activities at `GET /v1/compliance/activities`. One activity type, `claude_file_text_extracted`, is recorded when text was extracted from a file that a user added and the file had a Microsoft Purview sensitivity label. Its `purview_sensitivity_labels` field is an object whose `type` states how the label read turned out. The value `"found"` means the labels were read. The other three values each give a different reason why no labels are reported.

**`"not_applicable"`** concerns the file type. Labels are not read from files of that type at all. The value does not tell you whether such a file is able to hold a label, because it is returned in either case.

**`"unreadable"`** concerns the individual file. No label could be read, and the file is the cause. A damaged file produces this result, and so can a file in an older Office format such as .doc.

**`"not_checked"`** concerns the read. It either was not made or did not complete, and the reason is unrelated to the file's content. A timeout is one example.

The last two are the easiest to confuse. With `"unreadable"` the fault lies in the file, and with `"not_checked"` it lies somewhere else.

| `type` | Why no labels are reported |
|---|---|
| `"not_applicable"` | Files of this type are not read for labels |
| `"unreadable"` | The file itself prevented the read |
| `"not_checked"` | Something unrelated to the content stopped the read |

None of the three values says that the file is unlabeled. Label values also come from unsigned text inside the file, so they are a signal to alert on and not proof of how the file is classified.